**Q: Isn't "Improve onboarding" a perfectly good recommendation to end a research report with? It leaves the team room to decide how.**

The synthesize-research skill in Anthropic's product-management plugin uses that very phrase as its example of a recommendation that falls short. The skill says recommendations should be specific enough to act on, and it calls "Improve onboarding" not actionable. Its contrasting example, which it does consider actionable, is "Add a progress indicator to the setup flow". The first names an area and a wish, while the second names a particular change and the place in the product where it goes. When Claude uses the skill to turn raw feedback into roadmap recommendations, the second level of detail is the standard it is given.